**What do I deny in IAM to lock down all session writes on Claude Platform on AWS? Any gaps left afterward?**

Four denies block every write route under `/v1/sessions`:

```text
aws-external-anthropic:CreateSession
aws-external-anthropic:UpdateSession
aws-external-anthropic:ArchiveSession
aws-external-anthropic:DeleteSession
```

One path stays open, and it applies to sessions that run in a self-hosted environment. A principal holding `ProcessEnvironmentWork` can still stop such a session. That action lets a self-hosted sandbox worker poll for, acknowledge, heartbeat, stop and post results on environment work items. Its routes sit under `/v1/environments`, so the four session denies don't touch it. Grant `ProcessEnvironmentWork` only to principals that run self-hosted environment workers, and note that the `AnthropicSelfHostedEnvironmentAccess` managed policy includes it.